`ClaudeSDKClient` in the Python Claude Agent SDK handles both halves of file checkpointing. With checkpointing and `replay-user-messages` set in `options`, the first client captures the checkpoint from the first `UserMessage` that has a UUID and the session ID from `ResultMessage`. A second client resumes the session and rewinds.

```python
checkpoint_id = None
session_id = None

async with ClaudeSDKClient(options) as client:
    await client.query("Refactor the authentication module")
    async for message in client.receive_response():
        if isinstance(message, UserMessage) and message.uuid and not checkpoint_id:
            checkpoint_id = message.uuid
        if isinstance(message, ResultMessage) and not session_id:
            session_id = message.session_id

if checkpoint_id and session_id:
    async with ClaudeSDKClient(
        ClaudeAgentOptions(enable_file_checkpointing=True, resume=session_id)
    ) as client:
        await client.query("")
        async for message in client.receive_response():
            await client.rewind_files(checkpoint_id)
            break
```